Suppose two workloads use the same Claude model on Microsoft Foundry and you want to manage their configurations or rate limits separately. Deploy the model twice and give each instance its own name. Each workload then sends the name of its own instance as the `model` value in API requests. Foundry supports this pattern of multiple, differently named deployments of one model.